**How to rename an external key with the Claude API**

An external key is a CMEK (customer-managed encryption key) config owned by your organization. To give one a new label, call Update External Key, a beta organization endpoint of the Claude API, and send only `display_name`.

**Step 1: Get the key's ID.** The endpoint has one path parameter, `external_key_id`, a string of at most 2048 characters. An example ID is `ekey_01SDCCSbTxrXDpWc1phhtcfK`. Store yours in `EXTERNAL_KEY_ID`.

**Step 2: Choose the name.** `display_name` is a human-friendly display name. It takes a string from 1 to 255 characters long, or null, so an empty string is too short.

**Step 3: Send the request.** The route is `POST /v1/organizations/external_keys/{external_key_id}`, and the fields to change go in the JSON body:

```bash
curl https://api.anthropic.com/v1/organizations/external_keys/$EXTERNAL_KEY_ID \
    -H 'Content-Type: application/json' \
    -H 'anthropic-version: 2026-10-21' \
    -H "Authorization: Bearer $ANTHROPIC_API_KEY" \
    -d '{"display_name": "prod-us-key"}'
```

The `anthropic-version` header is optional on this endpoint; the call above sets it to `2026-10-21`. There is no need to resend `geo` or `provider_config`, because the update is partial and omitted fields are left as they were.

**Step 4: Check the result.** The endpoint returns a `BetaExternalKey` object. The example 200 response contains `id`, `type` (`"external_key"`), `attachment` (shown as `{"type": "attached"}`), `display_name`, `geo`, `provider_config`, `created_at`, `updated_at` and `user_profile_id`. Read `display_name` to confirm the new label, and compare `geo` and `provider_config` with their earlier values to see that the rename left them alone.